**File frame verdicts use the standard body**

A file frame is what an AI security server receives about a file when file checks are on in Inference hooks, a feature limited to Claude Enterprise organizations. The reply is the usual verdict JSON. `allow` lets the file proceed. `deny` refuses that upload, so Anthropic neither stores the file nor passes that copy to Claude. One gap remains: text that the app reads on its own and sends with the message might not be stopped by the deny.